**Sometimes our sandbox simply can't run the tests or the build. What should a Claude Sonnet 5.5 coding agent report then?**

It should name the check it didn't run and give the reason, in place of calling the change done. The verification paragraph recommended for Claude Sonnet 5.5's system prompt ends this way:

```text
Only if no real check can run here, say which one you did not run and why instead of reporting the change as done.
```

This is a last resort. The paragraph covers changed code that can be run, built or type-checked, and a real check means the project's tests, type-checker, build, or the changed command itself. If missing declared dependencies are the only obstacle, the model installs them first unless told not to.